The technology coordinator of a school district wants staff to stop seeing feedback buttons and internet lookups in the Claude Office add-in, but he worries that switching those off will also break running code. In the add-in's `access_policies` setting, a list of allow and deny statements, each feature has its own action slug.

`thumbs` gates thumbs up/down response feedback and the follow-up prompt. `web_search` gates the built-in web search and web fetch tools and the user-facing web-search toggle, and code execution is unaffected, which settles his worry.

```json
{ "effect": "deny", "action": ["thumbs", "web_search"] }
```

Other slugs include `addin.access`, the kill switch for whether the add-in runs at all on the open document, and `file.upload`, which decides whether a file may be attached to the conversation. `skills.authoring` covers creating, editing and uploading skills, while running admin-provisioned skills is unaffected.